**Flashcards: the numbers in the Compliance API**

Cover the answer, say the figure, and then state its condition. The Activity Feed is the endpoint `GET /v1/compliance/activities`.

**How many activities does the Activity Feed return when `limit` is absent?**
The default cap is 100 per response.

**What is the largest `limit` the feed allows?**
The maximum is 5,000. Small values such as `?limit=1` also work.

**How long are activities retained?**
They are kept for 6 years.

**Does that give a newly enabled organization 6 years of history?**
No. Recording begins when the Compliance API is first enabled, and earlier activity is not backfilled. An organization enrolled in Access Transparency is a partial exception, because those events are recorded even with the Compliance API off and some can predate enablement.

**When do `page` tokens expire on the local session messages endpoint?**
They expire 24 hours after the first page of the walk, where a walk means one pass through the pages. The clock runs from that first page. Finish or resume inside the window, or begin again without `page`.

**Does the local session list reject a token older than 24 hours?**
It does not. The older `page` token is accepted, but it is re-evaluated against the current retention boundary, which can cause sessions to be skipped. Complete list walks within 24 hours too.